**We filter `tools` by the user's permissions on every call. The code is the same each time, so the request prefix is stable, isn't it?**

The code is stable, but its output may not be. On Claude API models with preserved thinking, such as Claude Sonnet 5.5 and later, a `thinking` block's signature records the set of `tools` present when it was produced, and later requests must match. An array built from live state, whether permissions, plugins, connected MCP servers or a feature flag, can differ between request 1 and request 2. That invalidates the thinking.

Also inspect how descriptions and schemas are rendered. A `lookup_order` description that gains "Today is 2026-09-02." counts as a change. The order of tools in the array is ignored, since they are compared as a name-keyed set.